**Skill called `pdf-tools`, workdir `/workspace`, self-hosted. Full path? And does its bundled binary stay runnable?**

The path is `/workspace/skills/pdf-tools/`. Self-hosted sandboxes in Claude Managed Agents (beta) hold an agent's downloaded skills under the pattern `<workdir>/skills/<name>/`, where `<workdir>` is the worker's working directory.

Whether the binary stays runnable depends on who extracts the skill. Skills are allowed to contain executables that the agent runs directly. When the `ant` CLI worker or an SDK worker (Python, TypeScript, or Go) extracts a skill bundle, it preserves the executable permissions that the bundle recorded, so a file marked executable in the bundle is still executable afterward. If you download the skills yourself, setting the executable permissions becomes your task.